**Scope of Claude Code's hidden-credentials list**

The default hidden-credentials list of Claude Code's Bash sandbox (macOS, Linux, and WSL2, v2.1.341 or later) affects sandboxed shell commands only. Anything that runs outside the sandbox can still read locations such as `~/.aws`. That includes Claude's Read tool and unsandboxed retries. A repository you trust can also reach these locations through hooks and MCP servers. To stop the Read tool, add a permission deny rule for the path:

```
Read(~/.aws/**)
```